**Q: My `~/.zshrc` exports an Anthropic API key and I want it gone for good so Claude Code uses my subscription. I assume the same `sed` one-liner works on both my Mac and my Linux server?**

The two platforms use slightly different commands. On macOS, include an empty `''` argument after `-i`, then reload the file:

```bash
sed -i '' '/ANTHROPIC_API_KEY/d' ~/.zshrc
source ~/.zshrc
```

On Linux, leave that empty argument out:

```bash
sed -i '/ANTHROPIC_API_KEY/d' ~/.zshrc
```

Both versions target `~/.zshrc`, the zsh configuration file. Claude Code ranks a key in `ANTHROPIC_API_KEY` above a subscription login, so confirm the result: restart your terminal after the change and run `/status` in Claude Code to see the active authentication method.